A developer building a news digest bot reads the browser logs and sees that Claude opened an address unrelated to any news site. She had assumed Anthropic's servers screened destinations.

They don't. With the browser toolset in the Anthropic Python and TypeScript SDKs (beta), the Claude API applies no filter to the URLs Claude opens. The SDK checks no URL either, unless you give it a URL policy. Her toolset was constructed without one, so each `navigate` URL went unchecked to her driver, the code that operates the browser.

The fix is to write a function that refuses every URL the digest doesn't need and pass it as `url_policy` in Python or `urlPolicy` in TypeScript. The SDK then calls it before `navigate` runs. It covers `navigate` URLs only, so she also needs request interception and container egress rules for links and redirects.